A Java developer who wants tool search on a Claude API request can stay on the non-beta `client.messages()` path. The work consists of importing one class from `com.anthropic.models.messages`, setting its type on the builder and adding the result to the request's tools. That class is `ToolSearchToolRegex20251119`, and the type constant is nested inside it.

```java
import com.anthropic.models.messages.ToolSearchToolRegex20251119;

.addTool(ToolSearchToolRegex20251119.builder().type(ToolSearchToolRegex20251119.Type.TOOL_SEARCH_TOOL_REGEX_20251119).build())
```